A community radio station logs song requests with Claude Haiku 4.5. Every listener message is supposed to end in a call to the playlist function, and the developer also gave Claude a fixed token allowance for reasoning about garbled titles. The plan is to require the call through the `tool_choice` parameter.

The Claude API doesn't support that combination. The fixed allowance is manual extended thinking, `thinking: {"type": "enabled"}` with `budget_tokens`, and forced tool use is unavailable in that mode. Only two `tool_choice` values are supported:

```json
{"type": "auto"}
```

```json
{"type": "none"}
```

The first is the default. Claude Haiku 4.5 (`claude-haiku-4-5-20251001`) offers manual extended thinking only, so while thinking is on, the station's requests are limited to those two values. Adaptive thinking, on models that have it, accepts forced tool use except on those listed under "Forcing tool use". A forced call there skips thinking.